**What does a claude-for-manufacturing geometry estimate do when a drawing calls out a datum letter but never says which face it is?**

It assigns the datum from the dimension scheme, labels it inferred and asks the estimator. The worked example (sample data) in the geometry estimate contract of Anthropic's claude-for-manufacturing plugin shows both cases. Datum A is identified on the drawing and gets `basis: stated`. Datums B and C are referenced in the KC-2 feature control frame without their features being identified, so they get `basis: inferred`:

```yaml
datums:
  - { label: A, feature: "bottom face", basis: stated, source_ref: "drawing p1, view A, zone C3" }
  - { label: B, feature: "long side face", basis: inferred, source_ref: "drawing p1, KC-2 frame; feature not identified" }
  - { label: C, feature: "short end face", basis: inferred, source_ref: "drawing p1, KC-2 frame; feature not identified" }
```

An entry in `questions_for_estimator` then asks for B and C to be confirmed at Gate 3, the estimator's review.